A scheduled task in Claude Cowork can be created from any conversation by describing the work and how often it should run, for example: "Every Monday at 9 AM, summarize last week's messages in my team's Slack channels." Claude may ask about the details first. If asked to confirm, the person reviews the task name, schedule, and instructions, then selects **Schedule**. In the legacy interface, where the message box shows **Chat** and **Cowork**, the route is **Scheduled** in the left sidebar, followed by **New task > Create with Claude**.